The `Schema` field of `anthropic.JSONOutputFormatParam` accepts a `map[string]any`, which is how the Claude Go SDK takes a raw JSON schema for structured outputs (responses that follow the schema). The param nests inside two more structs: it is the `Format` of an `anthropic.OutputConfigParam`, and that value is the `OutputConfig` of `anthropic.MessageNewParams`.

```go
OutputConfig: anthropic.OutputConfigParam{
	Format: anthropic.JSONOutputFormatParam{
		Schema: map[string]any{
			"type": "object",
			"properties": map[string]any{
				"email": map[string]string{"type": "string"},
			},
			"required":             []string{"email"},
			"additionalProperties": false,
		},
	},
},
```

SDK-side transformation of such a map is done by `BetaJSONSchemaOutputFormat()`, on the beta API.